People who track regulatory developments, assess policy gaps and manage compliance obligations are the stated audience of the `regulatory-legal` plugin in anthropics/claude-for-legal. A user working outside that area is directed to `/legal-builder-hub:related-skills-surfacer` instead. Both the description of the audience and the pointer appear in the preamble that the plugin's `cold-start-interview` skill has Claude display ahead of the setup interview.